The DocSend connector, which connects Dropbox DocSend to Claude, lists financial services as a supported workflow. For this use, its Claude marketplace listing names managing sensitive client and stakeholder workflows, controlling access to shared materials, and monitoring engagement. It also names quickly answering questions about the user's DocSend data.